**Questions and answers: the "researching with AI" lesson**

**What does the lesson cover?**
It is part of Claude Academy's AI Fluency for Small Businesses course and trains two abilities. Owners learn to craft prompts that direct AI to collect and synthesize information relevant to their business, a skill the course calls Description. They also learn to assess AI-generated research for accuracy, relevance and appropriateness before acting on it, a skill called Discernment.

**What should a research prompt contain?**
It should contain context. According to the course, effective Description tells the AI three things: what your business does, what you are trying to accomplish, and what you specifically need to know. The lesson's reflection asks learners to consider how supplying business context changed the quality of the output compared with a generic query.

**Can I skip the evaluation step?**
No. The course states that Discernment is not optional. Specific claims in the research, including regulations, pricing data and deadlines, should be flagged and then verified against primary sources.

**Should every research task go to AI?**
That choice belongs to another skill in the course, Delegation, which means deciding what is worth handing to AI before any prompting begins.

**Who is responsible for the finished research?**
You are. The course's fourth skill, Diligence, consists of verifying the final product, attributing it and owning it.

**What habits does the lesson ask me to build?**
Its closing reflection asks which verification habits you will add to your workflow when you use AI for research, and the exercise asks what verification steps you would take before relying on the information for a business decision.